# Questions and answers: chat interfaces on Claude Opus 5.6

These answers are for developers moving a Messages API chat product to Claude Opus 5.6.

**My parser was written for responses without thinking. What changes?**
Make it handle thinking blocks in every response, and include their tokens in your budget, since thinking counts toward `max_tokens`. This step applies from Claude Opus 5, 4.8, 4.7, 4.6, 4.5, 4.1, Claude Sonnet 5.5, and Sonnet 5.

**How do I keep showing thinking, or the text between tool calls?**
From those same eight models, request summaries through `display`. The Ruby SDK calls it `display_`, and the C# and Go SDKs call it `Display`.

**Should I discard thinking blocks before the next turn?**
No. Send all of them back, and don't alter earlier turns. This holds from Claude Opus 5.5, 5, 4.8, 4.7, 4.6, 4.5, 4.1, Claude Sonnet 5.5, and Sonnet 5.

**A user's chat began on the old model. What do I send after the switch?**
Send the full history. That is the rule whenever a conversation changes models, regardless of which model you started on.

**Who needs to think about timeouts?**
Three groups do: applications that stream summaries, applications that use LiteLLM, and clients that wait for text. They should show progress and avoid timeouts when migrating from Claude Opus 5.5, 5, 4.8, 4.7, 4.6, 4.5, 4.1, Claude Sonnet 5.5, or Sonnet 5.

**My long chats rely on compaction. Is there anything to adjust?**
Allow space for long summaries on Claude Opus 5.6. Every starting model shares this step.